# Questions and Answers: The Zoom Plugin's Android Session Join Pattern

**What is this pattern and where is it found?**
It is a Kotlin example in the Video SDK skill of the Zoom plugin, a partner-built Claude plugin in the anthropics/knowledge-work-plugins GitHub repository. The example is a single function declared as `suspend fun joinVideoSession(sessionName: String, userName: String)`.

**In what order does the function work?**
A token is fetched, the SDK is initialized, a session listener is added, the session is joined, and finally video and audio are started.

**How does the token reach the join call?**
Fetching it is the first line of the function, and the value is held until the join several steps later. Both calls use the same `sessionName` and `userName`.

```kotlin
val token = tokenApi.getVideoSdkToken(sessionName, userName)
```

```kotlin
val joinResult = videoSdk.joinSession(
  sessionName = sessionName,
  userName = userName,
  token = token
)
```

**When should the app turn on its own video and audio?**
The plugin advises waiting until the join has succeeded. In the example, the join result is checked first, and only then do the last two lines run, starting video before audio:

```kotlin
videoHelper.startVideo()
audioHelper.startAudio()
```

**Does the pattern say anything about permissions?**
Yes, in its notes rather than its code. The Zoom plugin advises that camera and microphone permissions stay explicit in the app, and that the handling of a denied permission stay explicit as well. No line of `joinVideoSession` deals with permissions, which leaves that work to the developer's own code.